Writing an ES|QL (Elasticsearch Query Language) query that suits a given cluster involves finding out the schema and picking commands supported by that cluster's version. One skill in the Elastic plugin for Claude does both and then runs the result through the elastic CLI. This query-writing and query-running skill is listed as elasticsearch-esql.